**A plugin from our Claude Code marketplace got renamed, and now I'm seeing `Plugin "<name>" not cached at <path>`. What's the fix?**

Run this inside a Claude Code session:

```
/reload-plugins
```

It's a slash command typed in the session, not something for your shell. The situation comes up when a marketplace maintainer changes a plugin's `name` and records it in the `renames` map of `marketplace.json`, which migrates existing users from the former name to the current one. If you maintain the marketplace and users report this "not cached" message for the renamed plugin, pass along the same instruction.